A first-time founder wants to know how small a first version can be and still attract people willing to pay. HumanLayer's start, described in Anthropic's November 2025 article on Y Combinator startups, is a useful case. In August 2024 Dexter Horthy built a minimum viable product (MVP). "Our MVP was an agent that would coordinate with humans in Slack and could do basic cleanup, like dropping any table that hadn't been queried in 90+ days," he explained. A person stayed in the loop for a stated reason: "We weren't comfortable with an AI application running raw SQL unsupervised, so we wired in some basic human approval steps." Horthy demoed the MVP to different startups across San Francisco and won his first paying customers.